A 529 on Amazon Bedrock or Vertex AI has one specific cause worth checking with Claude Opus 5.6 and Claude Sonnet 5.6. On those two platforms, it is the status returned when an organization uses up its share of time to compile JSON output schemas. The Claude API reports the same condition as a 429 with error code `schema_compilation_rate_limit_exceeded`, so the status depends on the platform.